**How much memory does a 2 GiB event read limit take?**

A self-hosted Claude Managed Agents server needs a 10 GiB container memory limit to get an event read limit of 2 GiB, while 6 GiB of memory yields 1 GiB. The event read limit is the most thread event data the server loads, and a turn that reads a larger thread ends its session. Adding memory is therefore the way to accommodate long sessions. Turning up only `limits.max_event_read_bytes` can make the server run out of memory.